**Troubleshooting: Claude Code runs at a different effort level than the one I set**

*Symptom:* You configured an effort level, the control for how much Claude reasons, but the session uses another one.

*Check 1: a higher-priority source won.* Claude Code takes the first of these that applies:

1. The `CLAUDE_CODE_EFFORT_LEVEL` environment variable
2. A level picked in the session, such as with `/effort`, the `/model` picker, or `applyFlagSettings()`
3. The `--effort` launch flag
4. Your settings: the level saved for the model, or an `effortLevel` key
5. The model's default effort

A leftover `CLAUDE_CODE_EFFORT_LEVEL` in your environment beats everything below it, including a level chosen with `/effort`.

*Check 2: the key is in your user settings.* A top-level `effortLevel` key in the user settings file is ignored for Opus 5.5, Sonnet 5.5, Haiku 5.5, Fable 5.2, and newer models. For a default that covers every model, move the key to project, local, or managed settings, or include it in the settings you pass with `--settings`.

*Check 3: your organization overrides settings.* An Owner can turn on **Always start with the default model and effort level** at claude.ai/admin-settings/models. Any default level they set then overrides the level in user, project, and local settings, though only for the organization default model.

*Check 4: the model or a cap doesn't allow the level.* For an unsupported level, Claude Code substitutes the highest supported one at or below it, which is why `xhigh` becomes `high` on Opus 4.6. Caps from your organization or from your own settings can also limit the levels a model offers.